**Glossary: terms used in Claude Admin API work**

**Admin API.** The programmatic interface for administering a Claude organization. It is available to both Claude Console organizations and Claude Enterprise organizations.

**Managed resources.** The Admin API acts on organization members and their roles, organization invites, workspaces and the members in them, and API keys. It also covers service accounts, federation issuers and federation rules, but those three respond only to an `org:admin` access token.

**Organization role, Claude Console.** One of five organization-level roles. Playground access comes with all five.

- `user`: the playground.
- `claude_code_user`: the playground and Claude Code.
- `developer`: the playground and management of API keys.
- `billing`: the playground and management of billing details.
- `admin`: everything the other four roles allow, and management of users.

**Organization role, Claude Enterprise.** A different set from the Console one, which includes owners and a primary owner. The five names above describe Console organizations.

**Console Admin API key.** A credential whose value begins with `sk-ant-admin...`. An organization member must hold the admin role to provision one.

**`org:admin` access token.** An access token that carries the `org:admin` scope. For a user, obtaining it takes the admin role, the same bar that applies to provisioning a Console Admin API key.

**Personal key or service account key.** A key tied to an account. When it is scoped to the organization, the Admin API accepts it, and it has the permissions of the account it is linked to. It still can't be used on the service-account, federation-issuer or federation-rule endpoints.